**`group_by[]` on `cost_report`**

`group_by[]` is the request parameter that splits the results of the `cost_report` endpoint in Anthropic's Usage & Cost Admin API. Given the values `workspace_id` and `description`, it breaks costs down by workspace and by cost description. The Claude Cookbook's Python cost export uses exactly this pair, next to the date range; `start_time` and `end_time` below are `datetime` values.

```python
params = {
    "starting_at": start_time.strftime("%Y-%m-%dT%H:%M:%SZ"),
    "ending_at": end_time.strftime("%Y-%m-%dT%H:%M:%SZ"),
    "group_by[]": ["workspace_id", "description"],
}
```